**Q: Deleted a chunk of text in Claude Code by accident while typing. Any shell-like key to get it back?**

Press ctrl-y. Claude Code 2.0.49, released on November 21, 2025, added readline-style ctrl-y for pasting deleted text. "Readline-style" means the shortcut follows the readline convention, so if you already use ctrl-y elsewhere to restore text you removed, the same habit carries over to Claude Code. It also helps when you remove part of a message on purpose and then want to paste it back. The shortcut first shipped in 2.0.49, and `claude --version` tells you whether your installation is at least that recent.